Two complaints reach the engineer who runs a regional news site: pages get recomputed on every visit, and some readers still see last week's stylesheet after a release. Both concern caching, one of the areas in the example custom slash command from Anthropic's guide "Using CLAUDE.md files" (November 25, 2025). In Claude Code, such a command is a markdown prompt kept in `.claude/commands/`; this one is `performance-optimization.md`, run as `/performance-optimization`. Its caching section has four checks:

```markdown
### Caching
- Missing HTTP caching headers
- No application-level caching layer
- Absence of memoization for pure functions
- Static assets without cache busting
```

When he runs the command on the site's code, the prompt asks Claude to look for absent HTTP caching headers, a missing application-level cache, pure functions without memoization, and static assets that have no cache busting.